**Sessions that never start and leave no trace**

No GitHub comment, no SSM write and no CloudWatch logs: one failure in the long-horizon coding agent demo was invisible on every observability channel. The handler had yielded an error and returned at once, before the OTEL log exporter had run long enough to export. It did so because `get_github_token()` came back `None`, as Secrets Manager was being searched in a region that did not hold the secrets. LEARNINGS.md in `anthropics/riv2025-long-horizon-coding-agent-demo` traces the wrong region to an exported shell `AWS_REGION`, which `make update-runtime-env` had baked into the runtime's environment.